**Q: First month of Anthropic's 90-day life sciences AI roadmap: who meets, and what do we pilot?**

Days 1–30, called "Start and scaffold" in Anthropic's Enterprise AI Transformation Guide for Life Sciences, include convening a steering committee. That means confirming the executive sponsor, agreeing on decision rights and setting a meeting cadence that keeps pace with execution. The organization also picks one or two pilots from lower-risk, high-value use cases, such as scientific documentation or literature review, and defines exactly which workflow each pilot lives in. The guide notes that none of this groundwork produces output yet, but all of it determines whether the next sixty days hold up.